**Who is Orange, the manga company that uses Claude, and what does it do with it?**

Orange is a small startup in the entertainment industry, based in the Asia Pacific region, and Anthropic's case study describes it as a leading manga startup. It builds on the Claude Platform and uses Claude to bring English translations of digital manga to readers around the world. The work Claude takes on is the complex part of translation, which Orange automates. The company's stated priority in doing so is to keep the dialogue natural and to hold on to the distinct voices of the characters, since those qualities are what make manga unique.